Cost estimates for a streaming Claude app should count responses that never finish. If a safety classifier stops a response after some output has been produced, the Claude API charges for that output so far and for the input as well, even though the app is expected to discard the partial text. This is the billing rule for a refusal partway through a stream.